**Q: What old documents did the Tahoe Lead Removal Project give Claude, and what did it get out of them?**

The group had Claude process Bell Systems technical papers from the 1920s. From those papers, according to Anthropic's case study, Claude extracted information about cable design, choice of materials and original environmental considerations. The documents held critical information but were hard to read. Project organizer Evan Dreyer called them "incredibly dense" and said their language "isn't intuitive to modern readers." He described them as extremely long and complex documents in which he was "essentially looking for a needle in a haystack."